**Q: I've spent hours looking for whatever is breaking my Claude API prompt cache and found nothing. Do low cache reads always mean a bug?**

No. Two situations produce low `cache_read_input_tokens` without a cache-breaker, meaning a request change that invalidates the cached prefix.

The first is a workload whose input is mostly unique per-request payload, for example a different document on each call. That content can never cache. The second is misses that are artifacts of concurrent batch requests.

Neither one is a breaker, and neither has a fix. Check whether your workload matches either description before searching further. If it matches neither, keep looking for a real cause, such as dynamic content above a breakpoint or a mid-conversation model switch.